**`environments->create` in the Anthropic PHP SDK: arguments and return value?**

For a Claude Managed Agents environment you pass two named arguments. `name` is a string label, and `config` is an associative array describing the environment. The call returns an object whose `id` property has the form `env_...`.

```php
$environment = $client->beta->environments->create(
    name: 'my-dev-env',
    config: ['type' => 'cloud', 'networking' => ['type' => 'limited', 'allow_package_managers' => true, 'allow_mcp_servers' => true]],
);
echo "Environment ID: {$environment->id}\n"; // env_...
```

The method is reached through the client's `beta` property. You later give that ID to `$client->beta->sessions->create` as `environmentID`. In production, run this call during setup and leave it out of request handling.